A firewall change blocked `api.anthropic.com` for two days at Noor's company. Most developers couldn't open Claude Code, but one got a session with a warning that no remote policy applied. As the administrator, Noor wants a predictable outcome next time.

Cached server-managed settings (Team and Enterprise plans) should be expected to expire 24 hours after the last successful fetch. If the startup fetch fails after expiry, a developer on a saved Team or Enterprise claude.ai login usually can't start a session. A session that does start can run without server-managed settings, and the warning then says that no remote policy applies.

Setting `forceRemoteSettingsRefresh` makes Claude Code exit instead of running in that state. Noor should also restore network access to `api.anthropic.com`, which server-managed settings require.